A small machine shop's owner skipped setup, so no plant profile exists, yet the overnight report is due. Which day will it cover with nobody awake to say?

Claude for Manufacturing's `morning-plant-pulse` skill never stops to ask, since there is no one at 4am to answer. Normally it takes the production-day range from the `## Plant context` block and says which range it used. With no Plant context at all, it uses the latest complete production day present in the exports, says so in the freshness banner, and lists *no plant profile* among the gaps. It never picks today's date, which has no data.

The skill's reasoning is that a run that blocks on a question produces nothing. That is worse than a partial report, because the gap is only discovered at the meeting.